**Empty searches inside longer PowerShell commands**

Suppose `rg` finds no match in the PowerShell tool of Claude Code (in preview). Run alone as `rg foo`, it displays no error. Piped onward as `rg foo | Out-Null`, it does, even though the search itself worked. The same can happen with `grep`. Skill authors should take note, because a skill whose frontmatter has `shell: powershell` treats such a command as a failure. The message to recognize is `Error: Exit code 1`.